A freelance developer, Noor, works for three clients who each use the Claude API. She finds an API key in an old configuration file with no label and needs to learn which client it belongs to before running anything else with it.

The Claude API's Get Current Organization endpoint addresses this question:

```http
GET /v1/organizations/me
```

It retrieves information about the organization associated with the authenticated API key. The path ends in the fixed word `me` and has no placeholder for an organization ID, which suits Noor because the organization is the thing she doesn't know. The key that authenticates the request determines which organization is described. She sends the request with the unlabeled key so she can match the organization information to one of her clients and label the file.